**Letting a weekly cleanup delete old files**

Marco, a photographer, has Claude clear outdated exports from a folder every Friday, but the job stalls on a question about deleting files whenever he is out on a shoot.

For a scheduled task (a prompt saved with a schedule) in the Claude tab of Claude Desktop on third-party (3P), the prompt that asks before Claude deletes files in a folder offers **Allow for 30 days**. If an administrator has set a time limit on approvals, the option uses that number of days instead. The approval covers the folder and its subfolders until the date shown.

Two conditions decide whether Marco sees the option. It is offered only for a folder chosen on the task itself, and it isn't offered when the task's permission mode is **Auto**.